Three outcomes are possible when a student error listed in an interpretation-guide row is worked through on a question's actual numbers. Reaching that row's choice is a pass. Reaching another choice is a failure, repaired by correcting the mistaken choice or claim and then examining the row where the error landed. An error that doesn't apply to the question means the wrong-answer choice is unreachable and gets swapped for a producible one. For constructed-response items, the test is whether a student could give each named response type. Claude follows these rules in Gate B of Anthropic's k12-check-for-understanding skill, in anthropics/k12-teacher-skills.